Re-declaration comes first when a wrapped MCP server's tools change in a Claude Managed Agents (beta) self-hosted sandbox. It means declaring the server's tools again as `custom` tools, in one of two places: on the agent, or on a session through an agent configuration update, provided the session is idle. The second step is a restart of the worker, the process in your sandbox that acts as MCP client and lists the server's tools only at startup.